Stewdio is a plugin listed in the Claude marketplace for creating motion graphics, brand assets and animations. It works in two steps. The user first describes to Claude what they want to make, and then refines the result in Stewdio's visual editor. The listing sums this up in one line: "Create motion graphics, brand assets, and animations by describing them to Claude, then refine them in Stewdio's visual editor."